Streamed text from Claude's Messages API reaches Python code a few words at a time, and printing it well means two things: the pieces should run together as one reply, and each should appear immediately. Dropping the newline after every piece is the job of `end=""`, and showing the words without delay is the job of `flush=True`. Below, `stream` is the object opened by `client.messages.stream()` in the Anthropic Python SDK. An app can swap `print` for whatever call puts text on its user's screen.

```python
for text in stream.text_stream:
    print(text, end="", flush=True)
```